**Getting raw audio, its sample rate and channel count from Zoom on Windows**

Working with raw audio from the Zoom Meeting SDK on Windows means knowing where the bytes are, how many there are, and how to interpret them. `GetBuffer()` returns the audio buffer as a `char*`. `GetBufferLen()` gives its length in bytes, `GetSampleRate()` gives the sample rate in Hz, and `GetChannelNum()` gives the number of channels; these three each return a `uint32_t`. The Zoom plugin's Windows reference in Anthropic's knowledge-work-plugins repository documents all four as methods of `AudioRawData`.